**Choosing how to keep later turns on the fallback model**

When a Claude model refuses a request, a different model can answer it. Claude Platform calls this a fallback, and there are three ways to run one. They differ in what keeps the rest of the conversation on the model that gave the answer.

| Approach | What holds later turns on the answering model | Earlier `thinking` and `redacted_thinking` blocks on the retry |
| --- | --- | --- |
| Server-side fallback | Sticky routing | Handled for you |
| Client-side fallback | Its fallback state | Handled for you |
| Your own retry | Your code | Send unchanged with a fallback credit token; keep or remove with no token |

**Server-side fallback.** Pick this when the API should do the work. Sticky routing is how it keeps the follow-up turns in place. It isn't available for Claude Haiku 5.5: with `fallbacks: "default"` a declined request stays declined, and a `fallbacks` list returns a 400 error.

**Client-side fallback.** Here the fallback state does the job that sticky routing does on the server, so the conversation continues with the model that replied.

**Your own retry.** A developer can write the logic directly: detect the refusal, resend the request to a second model, then continue the conversation there. A retry with no credit token can go to any model, while one that redeems fallback credit needs a permitted fallback model of the requested model.

**If the conversation goes back.** Take a conversation that started on Claude Fable 5.2, fell back to `claude-opus-5`, and later returns to Claude Fable 5.2. On the first-requested model, Claude reads thinking from the original model and the fallback model alike, except for pairs that work only on the cloud platforms named under Preserved thinking.